**Finding out why a mod's transcript row didn't appear**

A Claude Code mod can ask for a transcript row and get nothing on screen. The mod may have hit the cap on rows it can hold at once, or no surface may be able to draw them, which produces the text `no attached surface draws placed rows yet`. The explanation arrives in the `reason` field, alongside `isPlaced` set to `false`, on the value that `$.ui.place` (Claude Code v2.1.314 or later) resolves with. A row the terminal did draw yields `{ isPlaced: true, requestId }`.